**`connection_id` lost in a timed-out exchange**

`connection_id` identifies the link between a customer's Claude organization and your user profile in Linked billing, a Claude Platform OAuth beta. It arrives in the code exchange response along with the OAuth tokens. If that exchange timed out yet the customer did get linked, you hold neither the ID nor the tokens. Recovery depends on the scopes you asked for:

- `billing:attribution` alone: have the customer approve again with that scope, which returns the same connection ID and a new access token.
- `offline_access` as well: follow the procedure for linking the customer again.